**`401` on the Linked billing status check and unlink endpoint**

HTTP `401` carries the same meaning on two Linked billing calls in Claude Platform OAuth (beta): the status check, `GET /v1/user_profiles/{id}`, and the unlink endpoint, `POST /v1/user_profiles/{id}/unlink`. It has three possible causes. The request has no credential, the credential is invalid, or the credential's federation rule doesn't grant the `workspace:developer` scope. The expected credential is an access token that the app's operator service account gets from Workload Identity Federation, where `workspace:developer` is the default scope.